**Compliance API: 404 on a role lookup. Next step?**

Do two checks. First, call the list endpoint for that kind of record and see whether the ID appears in it. For `Role not found.` that is the role list; the same approach applies to a 404 `not_found_error` on a group or an organization, each against its own list endpoint.

Second, reconcile the ID with the Compliance API's Activity Feed by reading the recent role, group, or organization activities. That comparison matters because an ID that was once valid can stop resolving: roles and groups can be deleted, and organizations can be unlinked from the parent tree that your key reads.